Allopurinol in gout, like modafinil in narcolepsy, is an older generic that patients usually try before newer drugs, so it normally gets moderate research as context. For a new xanthine oxidase inhibitor, though, it shares the mechanism and moves up to Level 1 as target-specific standard of care. Its default tier, in Anthropic's asset-comps skill (anthropics/life-sciences repository), is threat Level 2. That tier also takes Phase II programs, adjacent mechanism programs at Phase II or beyond, approved drugs now little used, and treatments the studied drug would follow or be added to, such as methotrexate in rheumatoid arthritis.